Creating new skills, modifying and improving existing ones, and measuring skill performance are the functions of a single skill offered through the Claude marketplace. That skill has the identifier `skill-creator`, written in lowercase with a hyphen. It comes packaged in the plugin called Skill Creator, where it is the only component that the listing shows as included.